**Q: I'm watching my usage closely. What makes a Claude Security plugin codebase scan in Claude Code expensive, and how can I spend less?**

A codebase scan can cost a lot of tokens. Three things drive the cost: the size of the repository, the scan effort (how deep the scan goes), and the model. You can adjust each one before you start:

* Scan a smaller area by picking one of the focused scopes the plugin offers, such as your authentication code.
* Choose `low` scan effort, a quick first look that skips the architecture map on a codebase scan.
* Change the model. The agents that hunt for and verify vulnerabilities run on your session's model, so run `/model` before starting.

A scan in your session counts toward your usage, and nothing runs until you confirm it.